`aws_review` is an account retention mode on Amazon Bedrock. It matters to platforms, meaning companies that serve Claude to their own end customers, when some of those customers don't use Enterprise Frontier Safeguards (EFS). Before serving such customers Claude Fable models or Claude Opus 5.6, the platform has to set its AWS account's retention mode to this value, in every Region it uses:

```bash
aws bedrock put-account-data-retention --mode aws_review --region us-east-1
```